A version 2 RSA key with no passphrase, stored as a PuTTY `.ppk` file and set as a host's identity file in Claude Desktop on Windows, is something the app's built-in SSH client can read, so the app connects with that client. The same happens if Windows blocks the app's sign-in helper from starting while a user is waiting and the host requests a password or a one-time code. Both cases apply when `sshTransport` is unset or `auto`.